# Questions about building a chat interface on the Claude Agent SDK for TypeScript

**Can the interface alter or suppress what the assistant says on screen?**
Yes. Version 0.3.152 introduced a hook event named `MessageDisplay`. A hook, meaning code that runs at a session event, can use it to transform assistant message text or hide that text as it is displayed.

**How can a session get a title from a hook?**
A `SessionStart` hook can set `hookSpecificOutput.sessionTitle`, also as of 0.3.152. The same hook can return `reloadSkills: true` when the session's Skills should be scanned again.

**Is there a way to show what a subagent is writing?**
The `forwardSubagentText` option, added in 0.2.119, sends subagent text deltas to the SDK consumer as a stream. A subagent is an agent started by another agent.

**A result appeared although the user typed nothing. How does the interface tell why?**
Read `origin` on the result. Version 0.2.126 added it to both `SDKResultSuccess` and `SDKResultError`. It carries the triggering message's `SDKMessageOrigin`, which separates results prompted by the user from `task-notification` followups.

**Can an agent picker work without restarting the session?**
It can on 0.3.161 or later, where `applyFlagSettings()` live-applies changes to `agent`. The new agent takes over on the next turn, and passing `null` resets the selection on the same schedule. Clearing with `null` dates from 0.2.132, which allowed it on top-level keys to remove flag-settings overrides.